An organization that can't keep leftover objects piling up in its customer-owned Amazon S3 bucket should contact its Anthropic account team, unless it is deleting the bucket's storage destination to end Anthropic's use of it. Cleaning them up by hand isn't the answer while a workspace uses the bucket. In the Enterprise Frontier Safeguards (EFS) beta, leftovers fall under the general rule against altering the objects Anthropic writes.